**Letting four designers in before four thousand employees**

An administrator at a large insurance company wants a handful of designers to work with Claude Design first. She would rather not rely on an announcement asking everyone else to wait, especially since Claude Design is on by default on Team and Enterprise plans.

Because her company is on an Enterprise plan, she can phase access with custom roles. The permission to use is the Design capability, which is found under Artifacts. She gives that capability to the role held by the first group and extends it to more roles as the rollout continues.

This staging lets the first designers create and validate the organization's design system, which keeps projects true to the brand, typography, color palette, and component patterns, before wider groups begin. Phasing access through custom roles applies to Enterprise plans.